**Worked Example: Demo Mode in the anthropics/healthcare Prior-Auth Skill**

The Prior Authorization Review Skill for Claude Code, in Anthropic's anthropics/healthcare repository, has a demo mode with two triggers that must both be present. The NPI, the provider's 10-digit identifier, must be `1234567890` or `1234567893`. The member ID must match the sample data, `1EG4-TE5-MK72` or `1EG4TE5MK72`.

**Case A: both values match.** A tester enters member ID `1EG4TE5MK72` and NPI `1234567893`. The skill forms the request ID by attaching a timestamp to the member ID:

```
request_id = f"{member_id}_{timestamp}"
Example: "1EG4TE5MK72_20251207_143022"
```

Demo mode activates. Claude is told to skip the NPPES lookup (the normal NPI check) for this NPI only, set `provider_verified = True`, and use the placeholder "Demo Provider, MD (Specialty from request)". The displayed message is: "Demo mode: Skipping NPPES lookup for sample NPI. Note: All other MCP validations (ICD-10, CMS Coverage) still apply."

The setup requirements do not shrink. The Intake & Assessment subskill needs three MCP connectors: NPI for verifying providers, ICD-10 for validating diagnosis codes, and CMS Coverage for finding and retrieving coverage policies. All MCP servers must still be connected and operational in demo mode, and the ICD-10 validation and CMS Coverage search both run as usual.

**Case B: only the NPI matches.** The same NPI arrives with a member ID outside the sample data. Demo mode stays off, the number is treated as a real NPI, and a normal NPPES lookup proceeds. The skill states that this rule prevents accidental demo mode activation in production.